A scientist with roughly 3 hours to spend, who prefers short practical exercises, can get a structured introduction to AI-fluent ways of working from Claude Academy. The program is split into 40 lessons of 2 to 7 minutes each, and the majority have the learner try things directly in Claude. No completion badge is awarded at the end. The course is in beta and is called AI Fluency for Scientists.